An organization planning its budget may ask how long reduced pricing on Claude will last. The answer depends on the organization itself: while it keeps its nonprofit status, the lower price continues. This is how the discount in Claude for nonprofits works on Anthropic's Team and Enterprise plans.